`cma-primitives.md` is a file in Anthropic's GitHub repository anthropics/launch-your-agent that inventories the features and primitives of Claude Managed Agents (CMA), Anthropic's hosted agent harness. It describes itself as the design substrate for the "launch your agent in ~60 min" skill. The inventory was compiled from a full read of the Managed Agents docs on 2026-06-14 and was refreshed against the live docs and the public release notes on 2026-09-21. It sets its own order of authority: if anything in the file drifts, the live public docs win.